**How to prepare for a first Claude Managed Agents request**

An agent in Claude Managed Agents is a reusable, versioned configuration: a model, a system prompt, tools, MCP servers and skills, created once and referenced by ID whenever a session starts. Four preparations come before the first request.

1. **Confirm where you will call it.** Agent configurations are provided through the Managed Agents API. That API is offered on the Claude API, Amazon Bedrock, Claude Platform on AWS, and Claude Models on Google Cloud (Anthropic managed), and its status is Beta on all four. On Amazon Bedrock, some agent setup behavior differs, so read the Bedrock-specific Managed Agents guide if that is your platform.

2. **Understand what you are opting into.** Claude Platform uses beta headers to give developers access to experimental features and new model capabilities before they become part of the standard API. Agent configurations are one of the features reached this way.

3. **Include the required header.** Requests that work with agent configurations need `managed-agents-2026-04-01`. It is the only beta header required for this feature, so copy the value exactly and do not look for a companion header.

4. **Decide when transcripts get deleted.** Sessions are stateful resources, and a session's transcript persists until you delete it. Managed Agents is not eligible for zero data retention (ZDR), with one exception for self-hosted Managed Agents under Legacy ZDR. If your application should not keep old transcripts, deleting them is a task for you to schedule.

Once an agent exists, this Python SDK loop reads back its version history, where `client` is the SDK client and `agent` is the agent you created:

```python
for version in client.beta.agents.versions.list(agent.id):
    print(f"Version {version.version}: {version.updated_at.isoformat()}")
```